**`join_status: proposed_normalization` in data-consolidate**

In the Claude for Manufacturing plugin, the `data-consolidate` skill marks rows with `join_status: proposed_normalization` when a key fix has been proposed but not yet approved. Those rows are not joined. Only a yes from the user changes their status to `normalized`. The skill keeps the two values apart because a downstream skill that reads the status alone must never take a proposal for a join.

```
join_status: proposed_normalization
```